**What exactly is in the per-reply record that a self-hosted Claude Managed Agents server keeps? I'm worried it's a second copy of every prompt.**

It isn't a copy of the conversation. The record that the server keeps for each model reply contains no conversation content. What it holds is IDs, plus people's identifiers if you use single sign-on, and those identifiers can be email addresses.

Its purpose is tracing: given a reply, an administrator can use the record to find the session it came from and the people behind it. The default retention is 45 days, and the record outlives the session, so it remains even after you delete that session.